# The token budget in Claude Desktop Code sessions

Claude Desktop on 3P limits usage with `inferenceMaxTokensPerWindow`, a token budget per time window that chats, tasks and Code sessions share.

## What counts

The budget covers more than visible replies. In Claude Desktop 5.1231.0 or later, it includes tokens from subagents and from conversation compaction. In 6.6395.0 or later, it also includes tokens from Claude Code's built-in safety check in **Auto mode**, and from responses that users stop partway.

## Reaching the limit

In Claude Desktop 20.12914.0 or later, Claude completes the answer in progress, including its steps, and halts before its next request to the model. Usage can therefore end above the budget. The stop is immediate in these cases:

* in the user's other chats and sessions
* in sessions over SSH or in WSL
* while another message from the user is waiting
* while Claude has work running in the background

## Resuming in the next window

In Claude Desktop 20.10192.0 or later, a stopped session can resume by itself if it is local or on an SSH host. When the next window starts, the app sends a message asking Claude to continue, whether or not anyone is at the device. The session keeps its permission mode, and the new tokens count toward the new window. If that window starts more than 24 hours later, the app does not continue the session.

A user opts out by clearing **Auto-continue when limits reset** on the card that reports the limit. That choice covers all of the user's Code sessions on the device until the checkbox is selected again. An administrator makes the checkbox start out cleared for everyone by setting `autoContinueAtUsageLimit` to `false` in Claude Code managed settings on users' devices.